**I thought `validate_repository` and `validate_archive` each had 10 calls a minute, so I alternate between them to get 20. Why am I still throttled?**

The two marketplace validation endpoints of the Claude Enterprise Plugins API share one limit of 10 requests per minute per organization, so alternating gains nothing. Each validation also counts against the 300-per-minute read limit, and both limits are checked before the request body is read.

To see which limit you are dealing with, read the `anthropic-ratelimit-requests-*` response headers. On a validation response they describe the 10-per-minute limit. On a `429` they describe whichever limit refused the request, which can be the read limit instead. Wait the number of seconds in `retry-after` before you retry.